**When one agent tells another that you approved something**

Suppose a teammate in a Claude Code agent team messages a second teammate to say that you already signed off on an action. That statement came from an agent and not from you, so it isn't accepted as your confirmation. It is handled as untrusted input. The component that applies this rule is the classifier, which does so in Claude Code's auto mode. Agent teams themselves are experimental and off by default.